**Q: I need to justify the work to my product lead. What do the people using our MCP integration actually get if we pair it with skills for Claude?**

Anthropic's "Complete Guide to Building Skills for Claude" names four benefits for MCP users when skills, meaning folders of instructions that capture workflows and best practices, accompany an integration. First, pre-built workflows activate automatically when needed. Second, tool usage is consistent and reliable. Third, best practices are embedded in every interaction. Fourth, the integration has a lower learning curve. The guide contrasts these with integrations that lack skills, where users connect the MCP but don't know what to do next and each conversation starts from scratch.